**The "impossible" verdict of `/goal`**

"Impossible" is the verdict that the `/goal` evaluator in Claude Code returns when it judges that the completion condition can never be satisfied. The evaluator is the model that checks the condition after Claude's turns. Claude Code responds by clearing the goal and adding a failed entry to the transcript, together with the evaluator's reason. No manual cleanup is required, so you don't have to run `/goal clear`.